Writing tests for a bike-repair workshop's assistant, a developer needs a list of hostile file locations that the note-saving code should turn away. So far the list has a single entry.

The notes go through Claude's memory tool: Claude requests operations on files under `/memories`, and the workshop's handler runs them, which makes blocking directory traversal (escaping the folder through a crafted path) the handler's job. Three pattern checks each deserve test cases:

- **Prefix:** a path must start with `/memories`.
- **Traversal sequences:** reject `../`, `..\\` and other traversal patterns, as in `/memories/../../secrets.env`.
- **Encoding:** watch for URL-encoded sequences such as `%2e%2e%2f`, which a search for literal dots and slashes misses.

These checks help, and they sit alongside another safeguard: resolving the path to its canonical form and verifying that it stays in the memory directory. All paths in all commands must be validated.